Semantic Versioning (SemVer 2.0.0) is the convention that the Anthropic C# SDK generally uses to number releases of its `Anthropic` NuGet package. The word "generally" matters here, because certain backward-incompatible changes may be released as minor versions. Two kinds qualify: changes to library internals that are technically public but not intended or documented for external use, and changes not expected to impact the vast majority of users in practice. A minor upgrade of this Claude API client therefore carries no strict guarantee against breaking changes.